**Shell mode (`!`) in Claude Code**

Shell mode in Claude Code runs a shell command directly when your input begins with `!`:

```bash
! npm test
! git status
```

Claude doesn't need to interpret or approve the command. You see progress and output in real time, and both the command and its output are added to the conversation context. Long-running commands can be moved to the background with `Ctrl+B`. If sandboxing is on, note that commands typed in shell mode run outside the sandbox in most sessions.